# Decision record: which GKE version to run under self-hosted Claude Managed Agents

**Context.** Our self-hosted Claude Managed Agents install runs each session's tools in a sandbox pod. On Google Kubernetes Engine (GKE), those pods rely on the Agent Sandbox add-on, whose behavior depends on the cluster version.

| Cluster version | Consequence |
| --- | --- |
| Below 1.35.2-gke.1269000 | Too old for the add-on. |
| From 1.35.2-gke.1269000, but before 1.36.3-gke.1767000 | The install uses the add-on's `v1alpha1` API, and an automatic GKE upgrade can break the sandboxes. |
| 1.36.3-gke.1767000 or later | The preferred starting point for a new install of the latest release. |

**Decision.** We are installing the latest release, so we move the cluster to 1.36.3-gke.1767000 or later first and then enable the add-on:

```bash
gcloud beta container clusters update <cluster> --enable-agent-sandbox
```

If the add-on turns out to be on already, we check whether a migration is needed. Having no sandboxes doesn't excuse that check.

**Alternatives considered.**

* *Install on the older cluster.* This is workable when an upgrade isn't possible. It obliges us to hold automatic upgrades and, once the install is done, to migrate the sandboxes before that hold ends.
* *Install release 0.16.0.* That release belongs on GKE 1.35 with automatic upgrades held. The hold matters because GKE has no way to return a cluster to an earlier minor version.

**Consequences.** On 1.36.3-gke.1767000 or later, Helm 4.0.0 through 4.1.0 is off limits for this install. The problem doesn't show on the first day: with those Helm versions the sandbox chart installs, yet it can refuse a `helm upgrade` afterward.